A platform engineer has a repository-auditing helper in Claude Code and wants its cached prompts to last an hour. She added `cacheTtl: 1h` beside `name` and `description`, which is the wrong place. The helper is a custom subagent, and `cacheTtl`, which chooses the prompt cache lifetime for its requests, belongs inside the `experimental` map rather than at the top level of the frontmatter.

```yaml
---
name: repo-auditor
description: Audits a large repository and reports what it finds
experimental:
  cacheTtl: 1h
---
```

The valid values are `5m` and `1h`, and Claude Code ignores anything else. It also ignores `1h` while her Claude subscription is using usage credits. The value takes the frontmatter's place in the cache lifetime precedence. Claude Code reads the field only from subagent files, and it requires v2.1.248 or later.